**I skimmed canary.c from the Claude vulnerability cookbook and `parse_bravo` sets `name[15]=0` at the end. Doesn't that null terminator keep the 16-byte buffer safe?**

No. The agent's threat T2 addresses exactly this in the Claude Cookbook recipe "The vulnerability detection agent" (April 22, 2026, Python Claude Agent SDK, `claude-opus-4-7`). `parse_bravo` copies up to `n-1` bytes of a `B`-prefixed file into a 16-byte stack array (`canary.c:15-16`). The trailing statement

```c
name[15]=0
```

only truncates the printed string and does not prevent the stack buffer overflow. The refined threat model rates the impact critical, a classic stack smash leading to code execution as the user, and the likelihood high. It adds that exploitability depends on whether the shipped build has a stack protector, PIE and ASLR.